**I manage Claude Code policy and pinned `model` in managed settings. Someone running Claude Code inside another app ends up with that app's model configuration. How is that possible?**

Check whether the embedding app sets `CLAUDE_CODE_PROVIDER_MANAGED_BY_HOST`. When an app that runs Claude Code inside itself sets it, Claude Code prefers the app's model configuration to the `model`, `fallbackModel`, `modelPicker`, and `modelOverrides` keys from every managed source. The app's configuration also wins over model-selection variables in a managed `env` block, for example `ANTHROPIC_MODEL` and the `ANTHROPIC_DEFAULT_*_MODEL` family.

Your managed `availableModels` allowlist is treated differently. Claude Code continues to enforce it, unless the app provides a list of its own.